**Q: There's a red line at the bottom of my Claude Code session saying `Auto-update failed · Run claude doctor`. What should I actually do, and what about other update failures?**

For that red message in the session footer, run the update yourself from your shell:

```bash
claude update
```

Other update failures have their own responses. If you see `Release verification failed for Claude Code`, run `claude update` or `claude install` again. When the download itself breaks, the message is `The connection dropped while downloading the update` or `Download timed out: exceeded the total deadline`. For either of those, run the update again or set your proxy.